"Creating Your Loop Scenario" is the exercise in the Description-Discernment loop lesson of Teaching AI Fluency, a Claude Academy course. It is estimated at 10 minutes and helps the instructor create a concrete lesson plan for teaching that loop. The instructor continues the AI conversation from Exercise 2 and tells the AI partner that they are designing a Description-Discernment lesson based on the same scenario as the previous exercise.